**Q: Flaky integration test: it lists a Managed Agents session's output files the moment the idle event arrives, and sometimes one isn't there. Bug in my C#?**

Probably timing. Files that a Claude Managed Agents agent writes to `/mnt/session/outputs/` may need a few seconds after the session goes idle before they show up in the listing, so a single immediate check can come up short. Have the test wait briefly and repeat the call when an expected file is missing:

```csharp
var files = await client.Beta.Files.List(new() { ScopeID = session.ID, Betas = ["managed-agents-2026-04-01"] });
```

Iterate each fresh result with `files.Paginate()`. Production code needs the same retry. Keep the `Betas` value on every attempt, since `ScopeID` depends on it.